**I have a Max plan and just signed in to Claude Code, but every request returns `API Error: 403 Request not allowed`. Where do I start?**

Begin with your subscription. On Claude Pro, Max, or Ultra, open claude.ai/settings and verify that the plan is active.

Next, look at your network. Corporate proxies can interfere with API requests, so if your machine reaches the internet through a company proxy, review the proxy setup in Claude Code's network configuration. This check applies to anyone behind such a proxy.

If you signed in with an Anthropic Console account instead of a subscription, the thing to confirm is different: that account needs the "Claude Code" or "Developer" role.